**Documentation scope of the MCP File Uploads Working Group**

The Model Context Protocol (MCP) File Uploads Working Group counts documentation among its in-scope work, and its charter names two pieces. One is the set of specification sections that cover file input declaration. The other is a migration guide written for MCP servers that currently rely on ad-hoc base64 instructions to obtain a file from the user.